# Decision guide: what an edit does to an `anthropic_beta_skill`

The `anthropic_beta_skill` resource of the Anthropic Terraform provider manages a Claude skill, a directory of files rooted at a `SKILL.md`. An edit to its configuration can publish a version, update the resource in place, or replace the skill. The difference matters because replacing a skill, like destroying it, deletes every published version.

| Edit | Result |
|---|---|
| Change a file | A new version is published |
| Change only the `betas` list | The resource is updated in place |
| Change the `name` in `SKILL.md` together with its directory | The skill is replaced |
| Change `display_name` | The skill is replaced |

**Revising instructions or supporting files.** Edit the file and apply, and the skill gains a new version.

**Adjusting beta headers.** The optional `betas` list carries values for the `anthropic-beta` header, sent on top of the provider's own `betas`. When the API stops accepting one of the values, fix the list and run `terraform apply -refresh=false`.

**Relabelling.** The `display_name` label is a single line of at most 255 characters, and it defaults to the `name` in `SKILL.md`. Changing it costs the skill all of its published versions.

**Renaming.** A new `name` in `SKILL.md`, changed along with the directory, also leads to replacement.

Both replacing edits are blocked by default. The boolean `deletion_protection` decides whether Terraform refuses to destroy or replace the skill, and its default is `true`. An intended replacement therefore takes two applies: the first sets `deletion_protection` to `false`, and the second carries the new name or label.